`anthropic`, the Claude API's Python SDK package, is not always declared in a manifest. A bare directory of scripts may have no dependency file, or the package may arrive transitively, pulled in by another dependency. In either case the 0.x to 1.x upgrade should not create a manifest. The code gets updated for 1.x, and an install command for the new version is provided with the upgrade report.